**I'm new to administering Claude Desktop. Home directories on our Linux SSH hosts are mounted `noexec`, so I have to put Claude Code there myself. Where do I download it from?**

Download it from `downloads.claude.ai` on a Linux machine that can reach that address, in an empty folder. `CODE` is the `Bundled Claude Code version` from the Claude Desktop release notes for your devices' release, and `CODE_BUILD` is the build for the host:

```bash
CODE="<Claude Code version>"
CODE_BUILD=linux-x64   # linux-arm64 on aarch64; linux-x64-musl or linux-arm64-musl on musl
curl -fsSLO "https://downloads.claude.ai/claude-code-releases/$CODE/manifest.json"
curl -fsSLO "https://downloads.claude.ai/claude-code-releases/$CODE/manifest.json.sig"
curl -fsSL -o claude "https://downloads.claude.ai/claude-code-releases/$CODE/$CODE_BUILD/claude"
```

You end up with the manifest, its signature and the `claude` program. Verify Anthropic's signature on `manifest.json` and compare checksums before installing. SSH remote sessions also need Claude Desktop's remote server preinstalled, which is a separate download.